Sometimes the code that Claude Code writes ends up differing from what the approved plan described. The AI-native SDLC playbook from Claude Academy handles this by pairing the two changes: the commit that carries the departure also carries the revised plan. Teams may consider a hook as a way of enforcing that plan and implementation stay synchronized. The file that gets revised is `plan.md`.